**Instructions in the example-command skill**

The example-command skill, a user-invoked skill in the Claude Code example-plugin from Anthropic's `anthropics/claude-plugins-official` repository, gives Claude three steps to follow when it is invoked. They appear as a numbered list under the "Instructions" heading of its `SKILL.md` file:

```markdown
When this skill is invoked:

1. Parse the arguments provided by the user
2. Perform the requested action using allowed tools
3. Report results back to the user
```